**Troubleshooting: finetuning Claude on Amazon Bedrock with `boto3` (Python)**

These entries apply to the workflow in the August 2024 Claude Cookbook tutorial for Claude 3 Haiku, in which a JSONL dataset on S3 is used to train a custom model on Amazon Bedrock.

**You are unsure whether your conversations are valid training examples.**
Each line of the dataset has a `messages` list, and four rules apply to it. The list needs two messages or more. A "user" message has to open it. An "assistant" message has to close it. Between those, the roles must take turns, so two user messages or two assistant messages in a row break the format. A logged chat that stops after the user's last question, for instance, fails the closing rule.

**You launched a job and cannot tell how it is going.**
Query the job during training with the `bedrock` client, the same one that created it, rather than the `bedrock-runtime` client. The job name serves as the identifier:

```python
import boto3

bedrock = boto3.client(service_name="bedrock")
job_name = "anthropic-finetuning-cookbook-training"
status = bedrock.get_model_customization_job(jobIdentifier=job_name)["status"]
```

The call's result has a `status` key, which the last line reads. Run it again whenever you want an update.

**Training is done, but you have no way to send prompts to the model.**
A hosting step is still missing. To use a finetuned model, you need to host it with Provisioned Throughput in Amazon Bedrock. After the model is ready with Provisioned Throughput, it can be invoked through the Bedrock API.